**Q: I assume the closing list in a P&L summary should stay general, something like a reminder to watch spending. Does the Small Business plugin's example agree?**

It doesn't. The profit-and-loss (P&L) narrative example in the month-end-prep skill of Anthropic's Small Business plugin says the watch list, the set of items to follow next month that closes the narrative, should be specific and actionable. It gives "keep an eye on expenses" as the kind of generic advice to avoid. The sample candle business's watch list for April has three concrete items: whether the post-launch sales slowdown stabilizes or continues, locking in a beeswax rate if possible, and USD 2,800 in deposits on an unshipped wholesale order.